**Do logins in Claude's built-in browser disappear when the task ends?**

*I signed in to a shopping account so Claude could check an order. I'm guessing that login gets wiped once the conversation is over?*

It doesn't. Logins you make in the built-in browser in Claude Desktop stay saved across sessions until you clear your browsing data or they expire. Anything you sign in to there is available to Claude in future Cowork sessions on that computer, so your shopping account can still be reachable in a later task.

Be deliberate about which sites you sign in to, above all those that handle money or personal information.